To give an agent the built-in tools of Claude Managed Agents, such as the shell tool `bash` and the file tools `read` and `write`, a developer opts in to a beta feature. Claude Platform handles that opt-in with a beta header, which opens features that are not yet in the standard API. For these tools, known as the agent toolset, the required header value is `managed-agents-2026-04-01`.